Putting a note into a collection or taking it out again corresponds to two tools, `add_note_to_collection` and `remove_note_from_collection`. Five more act on collections themselves: `create_collection`, `delete_collection`, `get_collection`, `list_collections`, and `search_collections`. Together these seven make up the collection tools that Mem, an AI notebook in the Claude Marketplace, provides to Claude.